**Worked example: looking for a rental with ANJU Singapore Property Search**

Suppose a user has added the ANJU Singapore Property Search plugin to Claude and writes that they want to rent an HDB flat in Singapore. ANJU is the property site at anjuspace.com, and the plugin lets Claude search, compare and check its listings from within the conversation. Homes for sale and for rent are both in scope, as are condos, executive condos and landed houses alongside HDB flats.

**Step 1: turning the request into a search.** The plugin teaches Claude to set ANJU's search filters from the user's request. Filters come first. A plain-words search is used only when the filters can't express what was asked.

**Step 2: showing the interpretation.** Claude is also taught to show how ANJU read the request, so the user can see how their words were taken.

**Step 3: narrowing the choice.** Say the user likes two of the results. The plugin teaches Claude to use ANJU's tools to compare homes, so the two can be weighed against each other. If the user asks what is close to each flat, or how long it would take to get to work, ANJU's tools cover what's nearby and commute times. For HDB flats, Claude can also check HDB price history.